**I work in public-sector IT and I'm curious whether any government has actually used Claude to check its own systems for security holes. Someone told me Alberta did, using Claude Code. Did I hear that right?**

You did. An Anthropic article dated July 6, 2026, titled "Government of Alberta uses Claude to find and fix cybersecurity vulnerabilities across government systems," reported that the Government of Alberta had been using Claude Code for this work. According to Anthropic, Alberta ran Claude Code with both Opus and Sonnet models, and the effort had three parts: reviewing the government's systems, finding vulnerabilities in them, and fixing those vulnerabilities.